**User profile count follows organization count**

User profiles for Linked billing, the Claude API beta that bills a customer's Claude organization, are allocated per organization and not per team. A profile is the developer's record for a customer, and the organization it links to is whichever one the customer selects while approving the app. Ask the customer how their teams use Claude organizations, then apply the matching case:

- Several teams in one shared organization: one profile covers all of them.
- A separate organization for each team: one profile for each organization.